**Q: Which models does commerce-agents use out of the box?**

Anthropic's commerce-agents repository sets three defaults in its role configs. The shopping agent's `model` is `claude-sonnet-5-5`, the merchant agent's `model` is `claude-opus-5-5`, and `memory_model` is `claude-haiku-4-5-20251001`.

| Field | Repo default |
|---|---|
| Shopping `model` | `claude-sonnet-5-5` |
| Merchant `model` | `claude-opus-5-5` |
| `memory_model` | `claude-haiku-4-5-20251001` |

The same ids are used on the Anthropic API and on gateways, so the deployment guide lists no different spelling for an in-house gateway. Other platforms can write ids differently, and the guide advises confirming them against the platform's catalog.